**Project types supported by C# LSP**

C# LSP, the plugin that brings the csharp-ls language server into Claude Code, supports .NET Core, .NET Framework and multi-project solutions, as stated on its Claude plugin marketplace listing. Its C# code intelligence therefore covers both of those .NET platforms, and it extends to solutions that contain more than one project. Separately, using the plugin requires .NET SDK 6.0 or later.